`allowed_hosts`, the list of permitted hosts in a Claude Managed Agents environment, also governs the `web_search` and `web_fetch` tools when networking is `limited`. This holds even though both tools run on Anthropic's servers. A `web_fetch` call for a URL whose host the list does not match returns an error result to the agent. `web_search` leaves out any results that come from unmatched hosts.